PR Review Toolkit is a plugin listed in the Claude plugin marketplace on claude.com. It packages six specialized agents into one suite, and its job is thorough review of pull requests (PRs). The marketplace listing describes the agents as specializing in comments, tests, error handling, type design, code quality, and code simplification.